**Q: I planned to confirm a token rotation by reading the token back from the response when I update my vault credential. The Claude API echoes it, right?**

No, it doesn't. Sensitive fields of a vault credential are never returned in responses, so the stored token can't be read back. For a static bearer credential, the example response from the beta Update a Credential endpoint (`POST /v1/vaults/{vault_id}/credentials/{credential_id}`, header `anthropic-beta: managed-agents-2026-04-01`) has an `auth` object with only two fields:

```json
"auth": {
  "mcp_server_url": "https://example-server.modelcontextprotocol.io/sse",
  "type": "static_bearer"
}
```

You see the credential's type and the URL of its MCP server, but no `token`. You can still replace the secret by sending `auth` with `"type": "static_bearer"` and a new `token` in the request body. The `type` must match the credential's current type, and `mcp_server_url` can't be changed.